The data retention exemption status on a Claude API user profile determines which of a vendor's two workspaces serves an end customer (one of the vendor's own customers): the one with zero data retention (ZDR) or the one with 30-day retention. Only `active` permits a move to ZDR. With any other value, or with no status at all, the requests stay in the workspace with 30-day retention. The response doesn't explain why the status is what it is.